Diego notices that one of his Claude Code plugins sits at an older release than the newest tag in its repository. A second plugin that he installed depends on it, and he cannot tell whether updates are broken or being held back on purpose.

Two releases from April 23, 2026 explain what to expect. Claude Code 2.1.119 made plugins pinned by another plugin's version constraint auto-update to the highest satisfying git tag, meaning the highest tag that the constraint allows. Claude Code 2.1.118 made skipped updates visible: when auto-update skipped a plugin because of another plugin's version constraint, the skip appeared in `/doctor` and in the `/plugin` Errors tab.

Diego can run `/doctor` or open that tab to look for a skip. A tag outside the constraint is not an auto-update target for a pinned plugin.